Three things are stated near the top of a competitive map made with Anthropic's asset-comps skill: when the research was done, what the map is not, and whether the indication was assumed. The date comes from the `researched_on` value in findings.json. The map calls itself a research aid built from the cited sources and says it isn't investment, medical or regulatory advice. An indication that was assumed instead of given is flagged alongside them. The skill, found in the anthropics/life-sciences repository, puts all of this in the template's "As of" line.